**Turning an agent risk framework into decisions**

Writing down what counts as untrusted content fixes an organization's trust boundary, and every later agent decision gets easier once that line exists. Another step is asking the identity provider, the SIEM (security investigation system) and agent vendors which of seven requirements they can demonstrate in the stack today: IdP-issued identity, connector allowlists, per-action approval, sandboxed execution, egress allowlisting, OpenTelemetry telemetry and an off switch. A third puts the most internally pressured use case through four risk questions to find approval conditions, not a verdict. Anthropic's Jason Clinton offers these starting points in his CISO guide to agentic AI.